**I always assumed a wrong key and a key without access throw the same thing in the Claude Python SDK. Don't they?**

They don't. The Anthropic Python SDK separates request and credential problems into four exceptions:

- `anthropic.AuthenticationError` means the API key itself is invalid.
- `anthropic.PermissionDeniedError` means the key lacks the permissions that the call requires.
- `anthropic.NotFoundError` points to an invalid model or endpoint.
- `anthropic.BadRequestError` signals a bad request, and its `e.message` attribute is what you read for the details.

Give each its own `except` clause around `client.messages.create(...)`. Your logs then show whether to replace the key, sort out its permissions, correct the model name or endpoint, or fix the request body.